**Self-hosted Claude Managed Agents: access and upgrade-time exception**

Self-hosted Claude Managed Agents is available by request: contact your Anthropic account team to ask for access. When a deployment has a problem, troubleshooting begins by making sure that you run the latest release. The exception is a deployment that's partway through an upgrade or a rollback, where that first check doesn't apply.